**My description explains exactly what the tool returns. What else could it possibly need?**

A trigger condition, meaning a statement of when the tool should be called. Claude API tool descriptions should be prescriptive about timing and not stop at function. "Looks up market data and news" tells Claude what the tool does. "Call this when the user asks about current prices or recent events" tells Claude when to use it, and a good description carries both.

This matters on recent Claude Opus models, which reach for tools more conservatively. For those models, putting trigger conditions in the description gives a measurable lift in should-call rate, which is how often the tool gets called in the cases where it ought to be.